**Interview: a platform engineer on protecting keys around Managed Agents**

*Why treat credentials as a topic of their own?*

Securing Claude Managed Agents, which is in beta, has two aims. One is to limit what agents can reach and do, and the other is to protect your Claude API credentials. In Anthropic's ranking, credentials in vaults come third, behind where the agent runs and network limits, and ahead of web tool restrictions, approval of risky actions and the smallest tool set.

*How should an application authenticate to the Claude API?*

Confine it to one workspace. If you can, use a Workload Identity Federation rule enabled in that workspace only. If you can't, fall back to an API key scoped to a single workspace. On Claude Models on Google Cloud (Anthropic managed), read up on access through Google Cloud IAM before trusting workspaces as the boundary.

*And the keys an agent uses for other services?*

Credentials belong in vaults. An environment variable credential has two settings to review. Set `injection_location` to request headers only; Java and PHP call it `injectionLocation`, and C# and Go call it `InjectionLocation`. Then set its `networking` (`Networking` in C# and Go) to `limited`, naming just the hosts that key is meant for. Self-hosted sandboxes do not offer environment variable credentials.

*Should everyone add an IP allowlist?*

No, it is optional. It restricts the addresses your organization's requests can come from, and an organization admin sets it up. It is worth considering when you use the first-party Claude API and your requests leave from fixed public IP addresses that you control. The risk is an incomplete list, because any address you miss can be locked out.